# Test cases for a plugin access calculator in Python

Installation settings decide who can use an organization-owned plugin in Claude Enterprise. This local Python helper models the rules that apply to the `installation_preference` values exposed by the Plugins API, and the assertions pin down each rule.

```python
RANK = ["required", "auto_install", "available", "not_available"]

def member_value(own, marketplace_default, group_values):
    if group_values:
        return min(group_values, key=RANK.index)
    return own or marketplace_default or "not_available"

assert member_value(None, None, []) == "not_available"
assert member_value(None, "available", []) == "available"
assert member_value("required", "available", []) == "required"
assert member_value("required", None, ["available"]) == "available"
assert member_value(None, None, ["available", "auto_install"]) == "auto_install"
```

The first three cases test the organization-wide value, reported as `organization_installation_preference`. The plugin's own setting comes first, then its marketplace's default, then `not_available`. In the second case the plugin object shows `organization_installation_preference_inherited: true`. Setting an organization-wide value ends that inheritance, and removing the setting brings it back.

Case four shows that a group's setting replaces the organization-wide value instead of adding to it, even when the group's value is weaker. This is why ending a pilot takes two steps: set the organization-wide value, then remove the pilot group's setting.

Case five covers a member in several groups that hold a setting. The most permissive value wins, in the order of `RANK`. Only groups holding a setting for this plugin belong in `group_values`. They are the role-based access control groups managed in User management, and deleting a group removes its settings from every plugin.

The results translate to member experience as follows. Both `required` and `auto_install` install the plugin, but only `auto_install` lets the member remove it. With `available` the member can install it on request, and `not_available` hides it.